Dmitri looks after staff accounts for a chain of veterinary clinics. He built neat groups for vets, nurses and reception in Microsoft Entra ID, yet none of them show up in Claude. He is about to retype the lists by hand.

Claude Enterprise reads groups from the identity provider (IdP), the system such as Entra ID or Okta that holds group definitions and membership. That identity sync depends on two pieces, and Dmitri should check both.

The first is the identity provider connection: without a configured connection there is no sync at all. The prerequisite also calls for single sign-on to be enforced. The second is the provisioning app, set up inside the identity provider. It is the IdP side of the sync, and without it groups don't push to Claude. Either gap blocks group setup.